**Combining memory, citations and image analysis in one agent (Claude Agent SDK, Python)**

An agent that remembers earlier turns, cites its sources and examines images needs one setting for each ability. Memory comes from using `ClaudeSDKClient`. Citations come from `system_prompt=RESEARCH_SYSTEM_PROMPT`, a prompt string that enforces source URLs. Search and image analysis come from `allowed_tools=["WebSearch", "Read"]`, while `max_buffer_size=10 * 1024 * 1024` makes room for base64-encoded images. The remaining `ClaudeAgentOptions` values are `model=MODEL` (where `MODEL` is `"claude-opus-5-5"`), `cwd="research_agent"` and `setting_sources=[]`, which keeps the run self-contained by not loading user and project Claude Code settings. This is the stateful agent of the Claude Cookbook tutorial "The one-liner research agent".